A parked session and no triage report is the result when an MCP tool permission drifts back to the platform default, because nobody is present during a scheduled run to answer an `always_ask` prompt. The guard against this is a look at the Managed Agents Console each time `ant apply` publishes a new agent version: four Sentry MCP tools enabled with **always allow**, all others disabled. The advice comes from the Sentry triage Managed Agents quickstart.